A ferry operator wants a delay digest written at dawn daily, and its developer is unsure whether her installed tools can schedule it.

On Claude Managed Agents, a scheduled job is a deployment, created during setup. Deployments are newer than the rest of Managed Agents, so she checks with `ant beta:deployments --help` or, in Python, `hasattr(client.beta, "deployments")`. Three routes exist:

1. `ant apply` with a `deployments/<name>.md` file added to the same command. It names the agent and environment by path, or a reused environment by its `env_...` ID.
2. The SDK's `deployments.create()` with `schedule`, `initial_events` and `async_tools`, after the agent and environment IDs exist.
3. Raw `POST /v1/deployments` with the `managed-agents-2026-04-01` beta header, for installed versions that lack deployments.

With raw HTTP, she leaves an upgrade note marking what later simplifies to SDK calls.